Subagents have a place in a commerce agent, says Anthropic's "A guide to the anatomy of effective commerce agents," when the orchestrator (the main agent) can call them as a tool for a narrow or self-contained task that benefits from its own dedicated context window. The guide's common production example is a deep-research subagent. It searches and reads documents, writes and runs code, traverses data models and hits dead ends, and only a compact answer comes back to the orchestrator.